**Finding changes to a workspace's API spend limit amount**

When someone changes the amount of a workspace-level API spend limit, Anthropic's Compliance API represents the change as its own kind of activity. Creating such a limit appears as `workspace_spend_limit_created`, and deleting one appears as `workspace_spend_limit_deleted`. A change in the amount is the third case. In the `data` array returned by `GET /v1/compliance/activities`, it is a `WorkspaceSpendLimitUpdated` object with the type `workspace_spend_limit_updated`.